A tutoring app's team has created a separate workspace in its Anthropic organization for the homework-feedback service. The service's non-human identity works in the default workspace, yet it cannot act in the new one.

The cause is membership. Every service account (`svac_...`), the named non-human identity a workload acts as, belongs to the organization's default workspace automatically. Any other workspace needs an explicit step: add the service account as a member of that workspace. Once the team adds the account to the homework-feedback workspace, it can act there.

Switching credential types would not avoid this step. The membership requirement applies to federated tokens, which come from Workload Identity Federation, and equally to service account keys scoped to the organization. With either one, the account must be a member of each non-default workspace it uses.